A newsroom's deploy script treats every failed upload of its style-guide plugin alike: log it and resend. Editors notice repeated versions. With the Plugins API on Claude Platform, the response to a single Create a plugin or Create a version request tells the script whether the files were stored:

| Response | Stored? | Action |
| --- | --- | --- |
| `400`, `401`, `403`, `413` | No | Fix the cause |
| `429` | No | Wait for `retry-after`, then resend |
| `503` with `error_code: "registration_pending"` | Yes | Run the skill registration again |
| Any other `5xx`, or no response | Possibly | Check what was stored first |

A `503` therefore needs its `error_code` inspected before the script picks a branch. These readings hold for one request only. The SDK retries by default, so an earlier attempt might have stored the files even when the last response says otherwise.